**Example: `anthropic_beta_claude_tag_bundle_target` for a Slack channel**

`anthropic_beta_claude_tag_bundle_target` is shown in the Anthropic Terraform provider's documentation with an example that attaches a Bundle to a Slack channel. The `resource` block sets three arguments. `bundle_id` receives a Bundle identifier starting with `capp_`, `slack_channel_id` receives a channel identifier starting with `slch_`, and `type` is set to "slack_channel".

```terraform
resource "anthropic_beta_claude_tag_bundle_target" "example_beta_claude_tag_bundle_target" {
  bundle_id        = "capp_011CZkZjLP1cWxj5EtMmdgbq"
  slack_channel_id = "slch_01SvpyRQK3nN6eH9uhRA7n1q"
  type             = "slack_channel"
}
```